**LLM gateways and API keys in Claude for Government**

An LLM gateway run by the agency is not a supported path for Claude Desktop on Claude for Government: the app cannot be routed through one. Claude for Government also issues no API keys for model requests. Those requests are proxied through the Claude for Government service to the model endpoint inside the FedRAMP High boundary.